**The `.env` file in Zoom Team Chat samples**

The `.env` file holds environment variables, and according to the Zoom plugin's Team Chat samples reference, all the Zoom Team Chat sample applications use one with a similar structure. It has three groups: five Zoom authentication variables, keys for third-party APIs where a sample needs them, and two server settings with the values `4000` and `development`.

```bash
# Authentication
ZOOM_CLIENT_ID=
ZOOM_CLIENT_SECRET=
ZOOM_BOT_JID=
ZOOM_VERIFICATION_TOKEN=
ZOOM_ACCOUNT_ID=

# Third-party APIs (if applicable)
ANTHROPIC_API_KEY=
UNSPLASH_ACCESS_KEY=

# Server
PORT=4000
NODE_ENV=development
```